Expiry alone doesn't free a slot for a certificate authority (CA) on a Claude Enterprise MCP tunnel. A tunnel holds at most 2 CAs, and an old one keeps occupying its place until it is revoked. A CA that nothing relies on any longer can therefore be revoked to take it out of the count. A setup token, which an Owner creates in claude.ai, lets the tunnel stack's setup component add, view, and revoke the tunnel's CAs. Revoking an unused CA belongs to the group of fixes called setup repairs.